The `architecture` skill in the incident.io plugin for Claude answers questions about how an organisation's own systems are built and run. It covers what a system is, who owns it and where it runs. Dependencies are covered in both directions: what the system depends on and what depends on it. The skill also deals with the real names of things.